**The Salesforce Connector for Claude: An Overview**

The Claude marketplace on claude.com includes a connector named Salesforce, presented with the tagline "Sell, serve, and operate at scale with Salesforce." An "Add to Claude" button on that listing is the way to add it.

Behind the connector is the Salesforce MCP Server. The listing's central claim about this server concerns access: teams can securely reach Customer 360 data and Salesforce capabilities without leaving the chat. The same sentence attaches a condition to that access, which is that Salesforce security, permissions and governance are honored throughout.

The listing names two audiences. The first is knowledge workers, who, it says, ask about pipeline, summarize cases, create campaigns, draft updates, and reason across accounts, opportunities and more. It describes this work as "grounded in real Salesforce data." Some of these tasks are about understanding existing records, such as a pipeline question or a case summary, and others produce something new, such as a campaign or a drafted update.

Builders are the second audience. For them, the listing presents the Salesforce MCP Server as a way to configure and customize Salesforce, with the stated aim of moving their teams "faster than ever." One server therefore covers both working with Salesforce data and shaping Salesforce itself, according to the listing.